`CreateUserProfile`, `ListUserProfiles`, `GetUserProfile`, `UpdateUserProfile`, `DeleteUserProfile`, and `CreateUserProfileEnrollmentUrl` make up the user profile IAM actions on Claude Platform on AWS.

```text
CreateUserProfile               POST   /v1/user_profiles
ListUserProfiles                GET    /v1/user_profiles
GetUserProfile                  GET    /v1/user_profiles/{id}
UpdateUserProfile               POST   /v1/user_profiles/{id}
DeleteUserProfile               DELETE /v1/user_profiles/{id}
CreateUserProfileEnrollmentUrl  POST   /v1/user_profiles/{id}/enrollment_url
```

All six are account-scoped. A statement whose `Resource` is a workspace ARN grants none of them, so the statement should use `Resource: "*"`.